**Are Claude voice mode conversations saved?**

Claude voice mode, the beta feature in which a user speaks to Claude and hears it respond, does save conversations. What gets saved is a textual transcript of the audio conversation. That transcript is kept in the user's chat history, just like a text conversation. Voice mode is available on all plans in Claude Mobile (iOS and Android), Claude Desktop, and the web.